**Q: Litigation dockets: which claude-for-legal template, which data sources, what steering event?**

The template is `docket-watcher`, which corresponds to the litigation-legal plugin in anthropics/claude-for-legal. It watches court dockets (Trellis, CourtListener) for new filings, deadlines and deliverables. Its steering event, meaning the instruction sent to the Claude Managed Agent session, identifies the case, the court and the matter:

```
Watch docket <case-id> in <court>, matter <matter-id>
```

Its leaf workers are docket-reader, deadline-mapper and tracker-writer. The last of these, tracker-writer, is the only worker with the `Write` tool. Like every template in the repository, it monitors, extracts and drafts, and a lawyer reviews, verifies and decides.